**I switched memory off in Claude and my monthly recap vanished. So those recaps are deleted now, yes?**

They are hidden, not deleted. Turning memory off in Claude hides your stored monthly recaps, the usage summaries shown under Reflect in Settings, but they remain stored. To remove them, select "Delete stored reflections" on the Reflect page and confirm with "Delete." That option works whether memory is on or off, so you don't need to turn memory back on first. Deletion covers all periods and all devices for the account you're using and can't be undone, though in some cases a recap can stay stored for longer.